In a bicycle shop's repair-booking assistant, the helper function that builds Messages API requests attaches no beta header. A developer is adding a step that has Claude summarize the chat once a repair quote is accepted, and has so far added only this to the request body:

```json
"compaction": {"type": "summarize"}
```

That parameter belongs to on-demand compaction, a beta feature of the Messages API, and the required beta header for it is `compact-2026-09-04`. The header goes on the request that asks for the summary. It also goes on every later request that carries the signed `compaction` block returned by Claude, so the helper should attach it to follow-up turns as well.

One platform delivers the value differently. On Amazon Bedrock (bedrock-runtime), the feature is available through the InvokeModel API, and the beta is sent in the request body.